A small studio built a video game dialogue generator with the OpenAI SDK, then pointed it at Claude through the OpenAI SDK compatibility endpoint. The lead programmer now wants to choose, call by call, whether the model runs only in the US, and he cannot find a way to do it from that code path.

The parameter he needs is `inference_geo`, and it is not available through the OpenAI SDK compatibility endpoint. It is available on three platforms:

* the first-party Claude API
* Claude Platform on AWS
* Claude Models on Google Cloud (Anthropic managed)

The studio can move these calls to the Messages API on one of those platforms, using a Claude 4.6 or later model. With Anthropic's Python SDK on the Claude API, the call looks like this:

```python
client = anthropic.Anthropic()

response = client.messages.create(
    model="claude-opus-5-6",
    max_tokens=1024,
    inference_geo="us",
    messages=[{"role": "user", "content": "Write a greeting for the innkeeper."}],
)
```